**A value changed in Git but never synced**

An e-book conversion service runs self-hosted Claude Managed Agents 0.17.0 on Kubernetes and deploys through Argo CD. Its configuration has `dispatcher.retentionDays` at `14`. While preparing the upgrade, an engineer sets it to zero only in the files for the new release.

That edit lands in the wrong place. On Kubernetes, 0.17.0 and earlier can delete files that a session still needs whenever `dispatcher.retentionDays` is more than `0`. The value has to be `0` on the old release, applied there before the upgrade begins, and it should go through Argo CD or whichever similar tool manages the deployment.

One more condition affects when the number can go back up. If any agent has been paused on Kubernetes, `dispatcher.retentionDays` stays at `0` until that agent's sessions have run again.